**`access_type` set to `passthrough` on a Claude user profile**

The `access_type` setting of a user profile takes the value `passthrough` when the profile is created by a gateway or reseller of Claude API access. User profiles, the opaque IDs that platforms assign to their end customers, do apply to gateways and resellers. Such a business creates one profile for each company that buys API access from it and sets `access_type` to `passthrough` on that profile.